The `WorktreeCreate` hook on a remote host supplies the working folder for Claude Desktop SSH remote sessions, in which the Claude Code engine runs on the host. When a user starts such a session with **Worktree** turned on, Claude Desktop runs the host's hook by default, and the session works in the folder that the hook creates. A failing hook means that the session doesn't start. The behavior requires Claude Desktop 18.57950.1 or later and a Linux host. Some configurations skip the hook, such as devices configured from the Enterprise Admin Console.